The prompt in an office-supplies reseller's feedback script has grown to half a page: two lines of customer text, surrounded by instructions about braces, key names and quoting. Its developer wants to separate what is being judged from what the answer looks like.

Structured outputs on Claude Platform make that split. The text to classify travels in an ordinary user message, and the schema passed in `output_format` defines the shape of the reply. The Python SDK example shows both, using `claude-opus-5-6` and `max_tokens=1024`:

```python
from pydantic import BaseModel

client = Anthropic()


class Classification(BaseModel):
    category: str
    confidence: float
    tags: list[str]
    sentiment: str


feedback_text = "Great product, but the delivery was slow."
response = client.messages.parse(
    model="claude-opus-5-6",
    max_tokens=1024,
    output_format=Classification,
    messages=[{"role": "user", "content": f"Classify this feedback: {feedback_text}"}],
)
```

The message contains only a short instruction and the feedback. The field names appear in the class alone.